`ANTHROPIC_AUTH_TOKEN`, when it holds an `org:admin` access token exported from the `ant` CLI for the Claude Platform Admin API, contains a short-lived value that nothing renews in place. Once requests begin returning 401, rerun the export, which obtains a new token if the old one has expired:

```bash
export ANTHROPIC_AUTH_TOKEN=$(ant auth print-credentials \
  --profile admin --access-token)
```

Should the 401 responses continue, repeat the `ant auth login` command used originally and export once more.